# The EventOccurrence object in MCP Events

The Events extension to the Model Context Protocol (SEP-3415, Final, created 2026-10-05) describes each delivered event with one structure, the `EventOccurrence`. It appears in three places: as an entry in the `events[]` array of a poll result, as the params of the push notification `notifications/events/event`, and as the body of a webhook event delivery. Push notifications also put the stream's subscription ID in `_meta`. Webhook endpoints receive control bodies too, and those are not events.

Four fields are required, as this entry from a poll result shows:

```jsonc
{
  "eventId": "evt_001",
  "name": "email.received",
  "timestamp": "2026-02-19T15:30:00Z",
  "data": {
    "messageId": "msg_xyz",
    "from": "dsp@anthropic.com",
    "subject": "MCP spec review",
    "receivedAt": "2026-02-19T15:29:58Z",
  },
}
```

`eventId` is a string, `name` is the event type, `timestamp` is an ISO 8601 string for when the event occurred, and `data` is an object that conforms to the type's `payloadSchema`.

Two fields are optional. `_meta` is reserved for protocol and extension metadata, and `payloadSchema` does not govern it. `cursor`, a string or `null`, marks the subscription's position after this event. Only push and webhook use it, because poll returns its cursor on the response. It is `null` for event types without replay.

The server assigns `eventId`. Where the upstream system has a stable identifier, such as a Stripe `evt_*`, a GitHub delivery GUID, a Kafka offset or a Gmail message ID, the server SHOULD reuse it. An event that surfaces through both a webhook emit and a poll backfill then has one ID and can be deduplicated. A server SDK makes up an ID only if the author provides none.

SEP-3415 records the accepted design; the current specification prevails over it.